An Amazon S3 bucket used as customer-owned storage for Enterprise Frontier Safeguards (in beta) has deletion timing for unwritten data that depends on the platform. On Claude Platform, Anthropic deletes Sealed Safety Data (encrypted prompts, responses, and model reasoning) that hasn't reached the bucket about 72 hours after the request. On any other platform, Anthropic can delete that data as early as about a day after the request.